**I expected `client.beta.files.download` to write the file to disk for me, yet nothing shows up in my folder. What am I missing?**

The saving step is yours. In Anthropic's TypeScript SDK, `client.beta.files.download(f.id)` gives you a response object. Read its bytes with `arrayBuffer()`, wrap them in a `Buffer`, and write that out with `fs`. For a file `f` listed from a Claude Managed Agents session:

```typescript
import fs from "fs";

const outDir = `session_files/${session.id}`;
fs.mkdirSync(outDir, { recursive: true });

const resp = await client.beta.files.download(f.id);
const buffer = Buffer.from(await resp.arrayBuffer());
const outPath = `${outDir}/${f.id}`;
fs.writeFileSync(outPath, buffer);
```

There are two awaits, one for the download call and one for `resp.arrayBuffer()`. Build `outPath` from the file's ID as shown, since `f.filename` is untrusted and shouldn't be used as a path. Check `f.downloadable` before downloading, because a session's listing includes mounted inputs.